**The timeline-report skill**

`timeline-report` is a skill included in Cowork Memory, a plugin in the Claude marketplace that provides persistent memory across Cowork sessions. It generates a chronological report of what happened across sessions. The skill is intended for requests such as "what have we done this week", "give me a history" or "what changed recently".